Consider an OAuth response whose `expires_in` runs out in five minutes, carrying a token whose `exp` claim is ten minutes away. A self-hosted Claude Managed Agents server that exchanged an assertion for this model gateway token treats five minutes as the lifetime by default, because the earlier time wins. To have the `exp` claim count alone, giving ten minutes here, use `jwt_exp`. The choice is made in `inference.credentials.exchange.expiry` (`CMA_INFERENCE__CREDENTIALS__EXCHANGE__EXPIRY`), which defaults to `expires_in` and applies only with the `oauth_exchange` supplier.